Watching production for bugs is traditionally a human task. Anthropic describes handing that monitoring of live deployments to agents: when a control band is breached, the breach is diagnosed and recorded as a new intent.md, the markdown file that kicks off the software development process. The lifecycle therefore continues as a loop. In "The AI-native SDLC playbook", where SDLC means software development lifecycle, this stage is called Maintain.